A sports-statistics site is moving to Claude Models on Google Cloud (Anthropic managed). Its developer has an older reporting job that she would rather not rewrite this month, and she also wants Claude traces to show up in the monitoring tool that the team already watches.

Both fit the Admin API endpoints on that platform. The usage endpoint of the legacy Usage and Cost API, `/v1/organizations/usage_report/messages`, is callable there. It is the only endpoint of the legacy API listed for the platform. The job must switch to the organization-level base URL and the platform's credentials. When she does rewrite it, the Usage and Cost Analytics API, which is in beta, is available at `/v1/organizations/analytics/usage` and `/v1/organizations/analytics/cost`.

For monitoring, the telemetry destinations API sends OpenTelemetry traces to the team's observability platform.